Clients are running again on your restored self-hosted Claude Managed Agents deployment, yet some things you switched off for the restore are still off. Two follow-up tasks handle them. For scheduled work that you paused, contact each creator and have them unpause only the scheduled deployments they still want. For the setting you disabled while preparing the restore, idle cleanup, check when it's safe to re-enable it before you turn it back on.